**My big monthly pull from the Claude for Government Analytics API fails with 400, 504, or 414 depending on how I build it, and one attempt returned 404. Should I just keep retrying?**

Change the request instead, according to the error:

- **400 `query_too_large`**: use a shorter range between `starting_at` and `ending_at`.
- **504 `query_timeout`**: use a shorter range, or group by fewer fields in `group_by[]`.
- **414 `Request URL is over 8 KiB or has more than 256 query parameters`**: send fewer values, split across several requests.

The 404 `no such Analytics API endpoint` has nothing to do with size. The path is wrong, so use one that ends in `/usage` or `/cost`, such as `/gateway-api/v1/organizations/analytics/usage` for token usage.